**Q: I'm a junior associate prepping a deposition of our own witness. I figured tight leading questions are the safest way to keep the testimony on track, so that's what the deposition-prep skill would draft, right?**

The skill takes the opposite position. According to the deposition-prep skill in Anthropic's claude-for-legal litigation-legal plugin, a friendly witness, meaning your own, calls for direct-examination style. That means open questions that let the witness tell the story.

The skill gives two reasons for avoiding closed leading questions with your own witness: they are usually improper, and they undercut credibility with the factfinder. It assigns the closed, leading, one-fact-at-a-time style to adverse or hostile witnesses instead, and it tells Claude to identify the witness's posture before writing any question.